**Q: When did the thinking summary streaming change happen, and who does it affect?**

Anthropic announced it in its changelog on Dec 21, 2026, in an entry titled "Thinking summaries no longer stream on Claude Opus 5.6 and Claude Sonnet 5.6." A thinking summary is a summary of Claude's thinking, separate from the response text. The entry is filed under the Engineering department and lists its account type as API, so it concerns developers who call these two models through an API account. On Claude Opus 5.6 and Claude Sonnet 5.6, each of those summaries now arrives all at once.